AWS IAM handles access management on Claude Platform on AWS at two levels. For organization membership, it takes the place of the Admin API, parts of which are not currently available on this platform. For workspaces, IAM policies that reference a workspace ARN decide who has access, because adding or removing users from individual workspaces is not offered. A workspace ARN has this form:

```text
arn:aws:aws-external-anthropic:{region}:{account-id}:workspace/{workspace-id}
```